**Auto mode asks for manual approval in a long conversation**

An ordinary permission prompt can turn up in an interactive Claude Code session even though auto mode is on. One cause is length: the conversation has outgrown the request sent to the classifier model, and Claude Code was unable to compact it by itself. Answer the prompt to settle the current action, then shrink the conversation with `/compact` so that later actions fit. The accompanying message is:

```text
Auto mode classifier transcript exceeded context window — falling back to manual approval (try /compact to reduce conversation size)
```